**`stop_reason` on `session.status_idle` (Claude Managed Agents, beta)**

`stop_reason` is an object on the `session.status_idle` event in the Claude API's Managed Agents beta. The idle event signals that the agent has paused, and the `type` field inside `stop_reason` explains the cause. That field takes one of five values: `end_turn`, `requires_action`, `retries_exhausted`, `budget_reached`, or `refusal`. The relevant part of an idle event after a normally finished turn looks like this:

```json
{
  "type": "session.status_idle",
  "stop_reason": { "type": "end_turn" }
}
```